**Q: I'm new to all this. Do I need VS Code to use Claude Code in a dev container, and does the container have to run on my own computer? One of my coworkers uses plain Vim.**

Neither VS Code nor a local machine is required. A dev container is a Docker container that holds your development environment, and it can run on your own machine or on a cloud host such as GitHub Codespaces. An editor that supports the Dev Containers spec then connects to it. VS Code, GitHub Codespaces, JetBrains IDEs and Cursor are examples of editors with that support.

Your coworker's case is the exception: editors without dev container support, such as plain Vim, are not part of this workflow.